# `OpenTelemetry is on`

`OpenTelemetry is on` is a reason that can follow `Code Mode (experimental) isn't available` in Claude Code, where Code Mode is the feature in which Claude writes JavaScript that makes tool calls. To keep events and metrics on, update Claude Code and meet Code Mode's telemetry settings requirement. If you would rather stay on your version and can work without OpenTelemetry export, unset two variables before starting a new session:

```bash
unset CLAUDE_CODE_ENABLE_TELEMETRY
unset ENABLE_BETA_TRACING_DETAILED
```